**When Claude uses `zoom`**

`zoom`, the computer use action that shows one screen region at full resolution, is what models such as Claude Opus 5.5 call when asked about small text or specific UI elements that aren't legible at the screenshot's default resolution. Examples include file names in a sidebar, tab titles, status-bar text, line numbers and button labels. If the model isn't zooming when you expect, ask about a specific region or element instead of the screen as a whole. The action is a member of `computer_toolset_20260801` on the Claude API.